When Claude Code refuses to launch a paid ultrareview, the cloud review in research preview that `/code-review ultra` starts, one possible cause is that usage credits are turned off for the account or organization. Paid reviews can't start without them. People with permission to manage billing are linked to the billing settings, where they can switch usage credits on. To see the current state of the setting or change it from inside Claude Code, run this command:

```text
/usage-credits
```